**My access token has the `org:admin` scope, yet it can't even list our Claude organization webhook endpoints. Shouldn't that scope be enough?**

Check which workspace the token is scoped to. For organization webhooks (beta on the Claude API), an `org:admin` token scoped to a workspace other than your organization's default workspace can't make any endpoint management request, listing included.

Three kinds of credential are accepted:

- an Admin API key
- an access token with the `org:admin` scope
- a personal or service account key scoped to the organization

An Admin API key can make every endpoint management request. With any other `org:admin` token, a personal key, or a service account key, what you can do depends on the account's organization role, and listing needs `developer` or `admin`.